Before connecting a new Claude workspace for its menu-translation feature, a restaurant software vendor must get that workspace onto the allowed list of an AWS KMS key it created earlier. The updated JSON is ready, but the developer hasn't found where to paste it.

For a key used as an Anthropic customer-managed encryption key (CMEK), the policy on an existing key is replaced in AWS:

1. In the AWS KMS console (https://console.aws.amazon.com/kms), open the key and click the **Key policy** tab.
2. Click **Switch to policy view** if it appears.
3. Click **Edit**.
4. Replace the JSON with the new key policy.
5. Click **Save changes**.

The workspace's compartment ID, the identifier that the policy lists, has to be added this way before the key is attached to the workspace. A key that already protects data needs one more statement besides the workspace-limited `AllowAnthropicCMEKCrypto` statement.